Something on an MCP tunnel's page in Claude Enterprise that every Owner fails to recognize, and that no host or cluster uses, escalates a token leak. It surfaces when the Owner reviews the tokens and sets the engineer's certificate authority (CA) list against **Certificates**. Such an item gets revoked, except where the unrecorded-CA exception applies, which bars revoking certificates. Either way, an unknown certificate or token leads to the compromised MCP tunnel procedure.